S3 Inventory is configured by the setup file for Enterprise Frontier Safeguards customer-owned storage on Amazon S3 (beta). It produces daily reports for the `slab/` and `media/` prefixes, which Amazon S3 delivers under `inventory/` in the same bucket. Two more reports cover those same prefixes under `safeguards-data/`, and they arrive under `safeguards-data/inventory/`.